Recent activity in other plugins can point to a task for which the community has already built a skill. The Legal Builder Hub plugin, listed in the Claude marketplace, checks for such a match and suggests the relevant community skill. The suggestion is made a single time and in a non-intrusive way. The component that produces these activity-based suggestions is the skill called related-skills-surfacer.